**AWS Agents plugin: what does "production hardening" actually include?**

The listing for AWS Agents in the Claude plugin marketplace names four topics under production hardening: inbound auth, IAM, rate limiting and cold-start tuning. The first two concern authentication and permissions, rate limiting caps how many requests are allowed over time, and cold-start tuning addresses startup delay. Production hardening is one of several skill areas in this plugin for building, deploying and operating AI agents on AWS. Cedar policies, evaluation, observability and debugging traces and logs are listed as separate skills rather than as part of hardening.